**Q: My command is still rough, but I'd love a few people to try it early. How do I make it obvious that it isn't finished?**

Ship it labeled as a beta. The plugin-dev plugin's command-development skill has a template for this in its marketplace-considerations reference for Claude Code slash commands. The label goes in the frontmatter (the YAML block atop the file) as `description: Beta command (v0.9.0)`, where the version is an example. The body warns "Features may change based on feedback." and gives a status block:

```markdown
BETA STATUS:
- Version: 0.9.0
- Stability: Experimental
- Support: Limited
- Feedback: Encouraged
```

Known limitations follow, such as unoptimized performance, some unhandled edge cases and incomplete documentation. Placeholder subcommands invite participation: `/command report-issue`, `/command suggest` and `/command join-beta`.